**Troubleshooting session updates in Claude Managed Agents**

These entries cover `sessions.update()`, the Managed Agents call that modifies a session after it has been created.

**The API answers "Not yet supported" when I pass `vault_ids`.**
Vault IDs, which reference MCP credentials, are create-only. The parameter appears on the SDK's update method, yet the API rejects it. Attach the vaults in the call that creates the session.

**I need to change tools, but the session is `running`.**
Tools and MCP servers can be updated only while the session is `idle`, so interrupt it and then send the update. If the session uses async tools, check what it is doing first. A `running` status can reflect an agent that is merely waiting on a call, and the interrupt would terminate that work.

**After my update, web search and web fetch are enabled again and the policy is `always_allow`.**
The new `tools` array left out settings that the old one held. Include the toolset's `default_config` and `configs`, along with the `permission_policy` of each custom tool, every time you send the array.

**I cannot change the system prompt or the `inference_geo` pin on a live session.**
Both are locked for the session's lifetime: the configured `system` field, and the model configuration of which the pin is a part. Extra system-level guidance can still be added between turns with a `system.message` event.

**I want to rename the session or alter its budget, and the `agent` fields have no place for it.**
`title`, `metadata` and `budget` are updated through their own session-update paths, apart from the `tools` and `mcp_servers` fields under `agent`.